**Organization-wide tool policy for connectors (Claude Enterprise)**

The organization-wide tool policy is a per-tool setting made for each connector under Organization settings > Connectors. On Claude Enterprise plans it acts as the ceiling on connector access. For every tool, Claude compares the policy with the grant a member gets from their custom roles and applies whichever is stricter. A policy of "Always ask" paired with a role grant of "Always allow" yields "Always ask." If either side says "Blocked," the tool is blocked. Role grants apply to members whose role is "Custom."